Recommending Q3 focus areas from two business files requires a Claude prompt that keeps the files apart and asks its question last. The template below does both. The placeholders in double braces are replaced with each file's text, and the request follows the closing `</documents>` tag. What numbers the files 1 and 2 is the `index` attribute of `<document>`. The layout applies to current Claude models, Claude 4.6 and later models and Claude Haiku 4.5 among them.

```xml
<documents>
  <document index="1">
    <source>annual_report_2023.pdf</source>
    <document_content>{{ANNUAL_REPORT}}</document_content>
  </document>
  <document index="2">
    <source>competitor_analysis_q2.xlsx</source>
    <document_content>{{COMPETITOR_ANALYSIS}}</document_content>
  </document>
</documents>

Analyze the annual report and competitor analysis. Identify strategic advantages and recommend Q3 focus areas.
```